**The Zoom meeting interface shows up fine in my Android app, but the user never gets into the meeting. Since the screen renders, my join parameters must be okay?**

A rendered screen doesn't clear them. In the fast decision tree of the Meeting SDK Android preflight runbook, from the partner-built Zoom plugin for Claude in anthropics/knowledge-work-plugins, a UI that loads but cannot join points to a wrong role, ZAK or password field, or to invalid meeting data. The ZAK is the credential used for host start flows when needed. Check those fields first, then the meeting identifiers the runbook names, `meetingNumber` and the password.